A translation agency's agent searches subtitle files, rewrites them and runs shell commands from clients' relayed requests. The developer notices that no call has ever waited for approval.

That is the default: the agent toolset in Claude Managed Agents (beta) uses the permission policy `always_allow`, which runs every call unapproved. It suits `read`, `glob` and `grep`, which read sandbox files and change nothing. For `bash`, `write` and `edit`, set `auto`, so the server evaluates each call. Switch one to `always_ask` if its changes outside the sandbox cannot be undone. Because client text is relayed here, `bash` gets `always_ask`. Python excerpt:

```python
tools = [{
    "type": "agent_toolset_20260401",
    "default_config": {
        "enabled": False,
        "permission_policy": {"type": "always_ask"},
    },
    "configs": [
        {"name": "read", "enabled": True,
         "permission_policy": {"type": "always_allow"}},
        {"name": "edit", "enabled": True,
         "permission_policy": {"type": "auto"}},
        {"name": "bash", "enabled": True,
         "permission_policy": {"type": "always_ask"}},
    ],
}]
```